**Whole message or accompanying text?**

Text stored on an MCP server either says everything the person wants to tell Claude or accompanies instructions the person writes. "Book a room for our team meeting next Monday at 10 a.m." stands complete, which makes it an MCP prompt, a saved message that gets sent. A workshop agenda is different: a staff member still writes a request such as "Book a room for each session" and includes the agenda with it. Material in that supporting role should be an MCP resource, data attached to a message.